In Viktor's literature-survey agent, helper agents (subagents) sometimes launch helpers of their own. He is drawing a tree of who spawned whom from saved transcripts and cannot tell which helper started the deeper ones.

The TypeScript Agent SDK exposes that link as `parent_agent_id` on `SessionMessage`, the record type returned by `getSessionMessages()`. For a message from a nested subagent, meaning one spawned by another subagent, it holds the `agentId` of the subagent that spawned it. It is `null` for main-session messages, for messages from top-level subagents, and for older sessions.

```typescript
import { getSessionMessages } from "@anthropic-ai/claude-agent-sdk";

async function nested(sessionId: string) {
  const messages = await getSessionMessages(sessionId);
  return messages.filter((m) => m.parent_agent_id !== null);
}
```

The property requires Claude Code v2.1.202 or later. The SDK version tracks the bundled Claude Code version, so Viktor needs an SDK release with the same patch number or later.